# Who runs what? Division of labor on Claude Platform

Architecture diagrams for Claude applications often blur one question: which party runs each piece. It arises at two levels, hosting and tools.

## Hosting

Each cloud offering lets an organization keep the account and billing that it already has, but the details differ.

- **Amazon Bedrock** is operated by AWS and sits inside the AWS security boundary.
- **Claude Platform on AWS** is operated by Anthropic, with the bill arriving through AWS Marketplace.
- **Claude Models on Google Cloud** are operated by Anthropic or by Google, and billing goes through Google Cloud.
- **Microsoft Foundry** provides Azure-native endpoints and bills through the Azure Marketplace.

An AWS customer thus chooses between two named offerings with different operators, while on Google Cloud a single name covers both possible operators.

## Tools

A tool is something Claude can call, and two features divide the work differently.

With **custom tools**, execution is the developer's job. Claude asks for a call, the developer's code runs the tool, and that code sends the result back. A library whose assistant looks up overdue books in its own database would write and run that lookup itself.

With the **MCP connector**, the tools belong to a remote MCP server. The connector joins Claude to that server so that Claude can call its tools, and the developer is spared from running an MCP client. The same library would choose this feature if its catalog vendor already offered a remote MCP server.